**I'm new to Claude Tag. If I give a Bundle my API token, does the session get to read it?**

No. In Claude Tag, a Bundle credential is a secret that the Bundle keeps for some outside service, such as a token for your company's internal API. When a session that uses the Bundle sends a request to that service, Claude Tag attaches the credential to the request. The secret is never handed to the session. One exception to the attaching applies in an Anthropic-hosted environment: it does not cover Claude's fetch tool, or API requests and Git operations on GitHub. You can create these credentials with the Claude API's beta Create Bundle Credential endpoint.